`messages`, on an on-demand compaction request (Claude API beta `compact-2026-09-04`), has to match the `messages` of a request that was already sent, exactly. Two requirements explain this. The kept turns, meaning those that remain after the summary, must directly follow the summarized messages. Also, the first kept message must not be one that the API would merge into the last summarized message, which rules out a message with the same role or a `role: "system"` message.